**Follow-up message after an advisor-assisted answer (Python)**

*My first request with the advisor works. How do I ask a second question in the same conversation?*

Append the assistant's entire `content`, add the new user message, and call again with the same `tools` and beta header. Claude's advisor tool (beta) puts `advisor_tool_result` blocks, which hold the advisor model's guidance, into the response, and they must go back verbatim. With the Python SDK, continuing from your first `response`:

```python
tools = [{"type": "advisor_20260301", "name": "advisor", "model": "claude-opus-5-6"}]

messages.append({"role": "assistant", "content": response.content})
messages.append({"role": "user", "content": "Now add a max-in-flight limit of 10."})

response = client.beta.messages.create(
    model="claude-sonnet-5",
    max_tokens=16000,
    betas=["advisor-tool-2026-03-01"],
    tools=tools,
    messages=messages,
)
```

Passing `response.content` whole, instead of extracting the text, is what keeps the result blocks intact.